**Which Claude models can lose earlier reasoning because of another account's standing?**

The rule depends on the model that your request goes to. It applies to requests to:

* Claude Fable and Claude Mythos models
* Claude Opus 5.6, Claude Opus 5.5, and Claude Opus 5
* Claude Sonnet 5.6 and Claude Sonnet 5.5
* Claude Haiku 5.5

For a request to any of these, the API can discard a thinking block (reasoning from an earlier turn that your code sends back) when a different account produced it and that account is no longer in good standing. You get an answer instead of an error, though the model produces it without the dropped reasoning.